Ingrid is editing the code in the Anthropic SDK for TypeScript that builds a final message from streamed updates. Some late updates leave a field out, some send an empty list, and some send a null token count. She needs to know which of these should overwrite what is already stored.

The rule the Claude SDKs share, written in the CLAUDE.md file of `anthropic-sdk-typescript`, is to apply a `message_delta` field only when it is present. Her three cases resolve as follows:

- An omitted key keeps the earlier value.
- A present key replaces the earlier value, even when it is an empty list.
- A `null` usage counter counts as omitted, so the earlier count stays.

Ingrid's code therefore decides by whether the key is present, not by whether its value is empty, and it treats a `null` usage counter as if the key were missing.